# How to Accept the EFS Terms in the Verification Portal for Customer Use

This how-to is for an Organization Admin whose company has Anthropic's approval to offer Enterprise Frontier Safeguards (EFS) to customers on Claude Platform. It covers the first setup step, which contains choices that are hard or impossible to reverse.

1. **Open the portal.** Go to the Verification Portal at portal.anthropic.com and find the **Enterprise Frontier Safeguards** card under **Programs**.
2. **Read the card before accepting anything.** It should mention your customers. If it does not, pick **Customer use** when the portal asks, and do that ahead of accepting the terms. You cannot switch back from **Customer use** on your own. If the portal never presents the choice, stop and ask your account team.
3. **Accept the current terms on that card.** One acceptance covers your company's own use of EFS as well as use by your customers. A different terms card in the portal concerns separate terms.
4. **Treat the internal organization step carefully.** Your internal use of Claude has to live in a different organization from customer traffic, and two workspaces in one organization do not meet that requirement. The card's setup steps can create your internal organization or link one, and a link is permanent.
5. **Note where customer use lands.** If the portal creates or links another organization for customer use, carry out all remaining steps there. If your organization processes protected health information (PHI) and the portal offers no alternative, stop and ask your account team.
6. **Keep going** through the card's setup steps until they send you to the Claude Console.